The owner of a small fabrication shop has no integrated systems, only a comparison sheet he filled in by hand and some test figures in an email. He assumes a design comparison tool will demand a CAD link or an ERP login first.

The `trade-study-report` skill in Claude for Manufacturing demands neither. Its compatibility note begins "Requires none." The skill runs entirely from a filled-in matrix and pasted figures, with no connector and no CAD backend, so he can supply his matrix of criteria, weights, options and scores and paste the test numbers.

Plants with more in place can use it. The skill reads the matrix and analysis results from Microsoft 365 documents, takes a variant manifest from the `design-space-explore` skill when one exists, and pulls cost from the ERP, either Oracle NetSuite or Infor M3, when that is connected.